"Empty is not fresh" is one of the rules in the "Absent is not zero" file of Anthropic's Small Business plugin. The file says a record with no activity date has never been touched, which is the worst case rather than the healthiest. Date comparisons silently exclude empty fields, so the records in most trouble drop out of the very list built to find them. Skills are told to rank an absent date above the oldest date and to name it differently.